Teams permissions for Claude's Microsoft 365 connector fall into separate groups that an administrator can revoke in Microsoft Entra for work or school accounts. Revoking Chat.Read, Chat.ReadBasic, ChatMember.Read and ChatMessage.Read blocks reading Teams chats, but channel messages stay readable unless ChannelMessage.Read.All is revoked as well. Revoking ChatMessage.Send, ChannelMessage.Send and Chat.Create blocks Claude from sending Teams messages.